Priya runs projection for a theatre and keeps her cues in rows and columns. She wants that table brought into her show project, along with Python that is called back when things happen.

The TouchDesigner plugin in the Claude plugin marketplace handles this area with the td-dat-family skill, which covers DAT operations. Its description lists four of them: table data, Python callbacks, parameter execute and CHOP execute. Priya's cue list is table data, and her scripts fall under Python callbacks.

The condition for use is broad: "Use when creating or populating any DAT." It applies whether a new DAT is being made for her cues or an existing one is being filled in. Because Claude writes and runs Python inside TouchDesigner on her computer, the plugin's listing warns that this can reach her files, the network and other programs.